Whether to retry or repair after a plugin marketplace validation fails outright depends on one value in the report. Resending later is the right response to `marketplace_validate_network_error`, `marketplace_validate_deadline_exceeded`, `marketplace_repo_access_denied`, `marketplace_host_unreachable`, `marketplace_host_timeout`, `marketplace_host_server_error` and `marketplace_host_rate_limited`. The deadline code may keep returning if outside plugin sources are too numerous or too big. Other values usually call for a fix, and new ones may appear. The field is `manifest_error_code`, returned by the Plugins API's Validate Plugin Marketplace Archive endpoint for Claude Enterprise organizations (not those with HIPAA readiness enabled).